Every Monday, an intern at a museum zips up the code for the audio-guide app and hands it over so that an AI helper can hunt for bugs. The copy step goes away with Claude Managed Agents, because a GitHub repository can be mounted directly on a session as a resource. A session is created from an agent that already exists plus an environment, and resources are what gets attached to it.

With the Go SDK, where these calls sit under `client.Beta`, the place for this is the `Resources` field of `anthropic.BetaSessionNewParams`. That field is a slice of type `[]anthropic.BetaSessionNewParamsResourceUnion`, and a repository entry fills in the `OfGitHubRepository` variant.

```go
resources := []anthropic.BetaSessionNewParamsResourceUnion{
    {
        OfGitHubRepository: &anthropic.BetaManagedAgentsGitHubRepositoryResourceParams{
            URL:                "https://github.com/museum/audio-guide",
            MountPath:          anthropic.String("/workspace/audio-guide"),
            AuthorizationToken: "ghp_your_github_token",
        },
    },
}
```

The slice is then passed as `Resources: resources` in the `client.Beta.Sessions.New` call.